Time saved with Claude went into more work rather than a shorter day for one Syracuse University staff member, according to an anecdote in Anthropic's Q&A on the university. Work that had once needed hours was finished in minutes, but when asked if that meant leaving early, he answered that it had not and that he had accomplished more instead. The employee was one of Syracuse's budget planning officers, and the account came from Chief Digital Officer Jeff Rubin.